**After I delete a project through the Compliance API, is everything in it gone?**

Not necessarily. For Claude Enterprise organizations, the Compliance API's Delete project endpoint, used on a project in the new projects experience, deletes the project together with its remote sessions, its attachments, and the memory that Claude keeps for it. It does not guarantee complete erasure, though. These kinds of content can be left behind:

- some remote sessions
- sessions from before an upgrade from a classic project
- scheduled tasks
- artifacts that the sessions published
- files left on users' computers or self-hosted runners
- files that users uploaded
- some chats

A 200 response tells you that the project itself is gone. It does not tell you that every item connected to the project went with it.